The currency and locale rule of Anthropic's Small Business plugin requires a country-specific skill to check the `Country` field before running its country-specific path. On a mismatch, the skill says so in one line, says what it can still do, and stops the country-specific math. The rule's example reads: "The quarterly estimate and 1099 paths are built for US federal tax. Your books are in the UK, so I'll hand your accountant the closed-books packet instead of a US estimate." Running a US calculation on a non-US business and labelling it an estimate is forbidden, because the rule exists to prevent a wrong tax number with a confident label.